**`scribe`, `rtms` and Meeting SDK Linux in the Zoom plugin**

The `scribe` skill in the partner-built Zoom plugin for Claude covers Zoom Scribe transcription, and its preflight runbook opens by confirming that Scribe is the right product at all. Transcription that is file-based or storage-based stays on `scribe`. A live meeting media stream, or live transcription done without a bot, should use `rtms` instead. When the design is a meeting bot that joins the meeting and records it before anything is transcribed, the runbook says to chain Meeting SDK Linux first.